**AskUserQuestion in the Claude Agent SDK for TypeScript**

The AskUserQuestion tool gained support in version 0.1.71 of the Claude Agent SDK for TypeScript. One condition applied to applications that used the `tools` option, which specifies the exact set of built-in tools available to the agent: they had to include `'AskUserQuestion'` in that list to enable the tool.

```ts
tools: ['Bash', 'Read', 'Edit', 'AskUserQuestion']
```